**Q: I run a small shop and have never used a CRM. If I install Anthropic's Small Business plugin, will the crm-autopilot skill just tell me to go buy HubSpot?**

It won't. The crm-autopilot skill, part of the Small Business plugin in the GitHub repository anthropics/knowledge-work-plugins, includes a reference called "The Lightweight CRM" for owners who have no CRM (a system for tracking customers and deals) at all. The skill describes those owners as a large share of the segment, and it says that telling them to buy HubSpot "is not an answer." Its instruction to Claude is to build them a CRM in a spreadsheet or in Notion and then maintain it exactly the same way it would maintain HubSpot.